The ticket-triage skill in Anthropic's customer-support plugin categorizes, prioritizes and routes incoming support tickets, and the first of its triage best practices concerns reading. It advises going through the full ticket before assigning a category such as bug, how-to, billing or security. The skill's stated reason is that "context in later messages often changes the assessment," so the opening message alone is not treated as enough to categorize from.